The address app.plintify.com is the destination of a connector bundled in a Claude plugin for Italian building paperwork. That bundle also carries skills for writing a bill of quantities (computo), drafting specifications (capitolato), scheduling works (cronoprogramma), handling new prices mid-project (nuovi-prezzi), closing a site (chiusura-cantiere) and reading a firm's data (dati-dello-studio). Both the connector and the plugin are named Plintify, as shown under "What's included" on its Claude marketplace page.